**Reading a failed activate response for an S3 bucket**

*I'm scripting External Storage activation for an Amazon S3 bucket. What does a failed check look like, and how does my script find out what went wrong?*

For customer-owned storage with Enterprise Frontier Safeguards (in beta), the Admin API activate request answers a failed check on an S3 bucket with HTTP 400 and `error.details.error_code` equal to `storage_verification_failed`. The specifics are in `error.details.failed_checks`, which has one object per problem. Each object has three fields: `check`, `role`, and `message`.

Have your script print all of the entries. Resolve every listed problem, then send the activate request again. The `already_registered` check is an exception with a fix of its own.